**I keep bouncing between my mail app and my chat with Claude. If I add the Spark plugin, can I just stay in the chat and have Claude deal with my inbox from there?**

Yes, that is the workflow the Spark plugin is built around. You can ask Claude about your inbox and then have it read threads, organize the inbox and draft replies without leaving the conversation. For example, you might ask which threads need a response and then ask for drafts of those replies. Organizing and drafting both count as write access, so they work only on accounts where you have enabled it in Spark Desktop > Settings > AI Agents.